The flashcards skill in Anthropic's law-student plugin begins by loading context. Its first step reads the plugin's config file for the student's current classes, weak subjects and outline locations. If a deck for the subject already exists, it loads that too so the build is incremental. Any source the user provides, such as an outline path, notes or a casebook excerpt, is loaded as well. The two paths are:

```
~/.claude/plugins/config/claude-for-legal/law-student/CLAUDE.md
~/.claude/plugins/config/claude-for-legal/law-student/flashcards/[subject]/cards.md
```